Getting each developer's Claude Code token and cost metrics into an observability stack that you run, in near real time, has exactly one solution. It doesn't depend on how the organization accesses Claude Code, so it suits Teams and Enterprise plans, the Claude Console, and cloud providers alike. That option is OpenTelemetry export.